When a model-filtered query to Claude's beta Usage and Cost Analytics API succeeds but finds no usage, check the spelling of the model name, because a misspelled one matches nothing without raising an error. The restriction itself comes from a list filter, which exists for most groupable dimensions and doesn't depend on grouping. This Python SDK call filters by workspace with no `group_by` at all:

```python
rows = client.beta.organization.analytics.usage.list(
    starting_at="2026-09-01T00:00:00Z",
    ending_at="2026-09-08T00:00:00Z",
    workspace_ids=["wrkspc_01JwQvzr7rXLA5AGx3HKfFUJ"],
)
```